Once a quarter, a genealogy site needs Claude to summarize a huge set of scanned parish record transcripts. The developer built a throttle that slowly raises traffic, because sudden volume on the Claude API caused 429 errors from ramp limits, the caps on how fast token usage on a model can grow.

The Message Batches API suits this job, since it isn't subject to ramp limits. The site can submit the transcripts as batches without the warm-up code.

Batches aren't unlimited, though. The Message Batches API has its own set of rate limits: a requests per minute (RPM) limit to all API endpoints, and a limit on how many batch requests, the individual parts of a Message Batch, can be in the processing queue at the same time. These limits are shared across all models, so dividing the transcripts between two Claude models adds no batch capacity.